How can an agent on the Claude SDK tool runner (beta) ask a person before a tool acts? Put the question in the tool's run function: if the person says no, return a "user declined" result to Claude and do not execute the action. No other gating pattern works across all of the runner's SDKs (Python, TypeScript, Java, Go, Ruby, PHP, C#). Even so, this need, known as human-in-the-loop approval, is the control for which the manual agentic loop is recommended over the runner.